The Asana plugin for Claude Code is used through requests in plain language once it is connected. Its README suggests "list my Asana workspaces" or "show my assigned tasks" as first tests. It also offers three usage examples: "Create an Asana task in the Backend project titled 'Fix login bug' assigned to me.", "What are my Asana tasks due this week?" and "Search Asana for projects about onboarding."